**OAuth or a manual API key**

Two kinds of authorization come up when a user links a Cloudinary account to Claude. OAuth authorization, performed after installation, is the step that connects the account. Manual API key setup is required for one server, Mediaflows, which is the server for automated media workflows. Both requirements belong to the Cloudinary plugin, listed in the Claude plugin marketplace on claude.com.